**When the first version of the plan doesn't fit**

A weekly plan may come out too long, too sparse, or in a font the reader dislikes, or it may lack details such as who is attending each meeting and their email addresses. None of this requires starting over. Continuing the same conversation with a follow-up prompt is enough for Claude to rework the document it produced, whether that means condensing it, expanding it, altering the spacing or font, or inserting the missing meeting details.